Making a Python request to `claude-opus-5-6` run only on US-based infrastructure does not change the message list or the client setup. After creating the client from the Anthropic Python SDK, one more keyword goes into the Messages API call, next to the model name and token limit. That keyword is `inference_geo`, supported on Claude 4.6 and later models.

```python
client = anthropic.Anthropic()

response = client.messages.create(
    model="claude-opus-5-6",
    max_tokens=1024,
    inference_geo="us",
    messages=[
        {"role": "user", "content": "List three uses of a hash table."}
    ],
)
```